**Comparing the three deployment contexts in legal-builder-hub**

During setup, the `cold-start-interview` skill of the `legal-builder-hub` plugin (anthropics/claude-for-legal) asks how the user will use the community skills they install: alone, shared across a firm, or embedded in a product or service shipped to others. The answer is the deployment context. It is stored in the profile under `## Sources I trust` in this form:

```
Deployment context: [personal | firm-internal | product-embedding]
```

The context seeds the `licenses:` list in `allowlist.yaml`, and `/legal-builder-hub:skill-installer` refuses to fetch a skill whose license is missing from that list.

| Context | Licenses seeded | Extra |
|---|---|---|
| Personal | `MIT`, `Apache-2.0`, `BSD-2-Clause`, `BSD-3-Clause`, `ISC`, `CC0-1.0` | None |
| Firm-internal | The Personal list plus `LGPL-2.1-only`, `LGPL-3.0-only`, `MPL-2.0` | None |
| Product-embedding | The Personal list | A comment at the top of the file |

Firm-internal has the longest list. The skill describes LGPL and MPL as file-level copyleft that is fine when the user is not distributing.

Product-embedding, which the skill calls the strict option, returns to the six Personal licenses and adds this line at the top of `allowlist.yaml`:

```
## License review required before shipping — anything not on this list needs legal sign-off.
```

Strong copyleft licenses, GPL and AGPL, are deliberately left out of the Product-embedding defaults. According to the skill, they create obligations that need legal review before shipping, so adding them takes a deliberate edit to the file.